**Q: Longest single turn Anthropic recorded from Claude on repository tasks? Did anything max out 128k?**

One turn from Claude Fable 5.1 reached the 128,000-token output cap in Anthropic's internal repository-task runs. Claude Opus 5.5 never came close: its longest turn was about 61,000 tokens, so none exceeded 64,000.

Turns beyond 64,000 tokens were very rare for the Fable models too. With the cap at 128,000, Claude Fable 5.1 had 2 such turns out of 14,331, and Claude Fable 5.2 had 7 out of 17,750. The Fable 5.2 count includes the turns of attempts that were canceled and run again. These counts come from a plain API agent loop on about 130 tasks.